**Q: How does the Claude Code Migration Kit know which files are already finished if a migration run stops halfway?**

It checks the disk. Section 4 of the kit's rulebook template (`templates/RULEBOOK.md` in anthropics/code-migration-kit-with-claude-code), "Naming and output paths," says done-ness is detected by output files existing on disk. A translated file counts as done when its output file is present. Because completion is read from the filesystem this way, the naming and path rules in that section are what make the whole run resumable. The template says so directly: these rules "are not style preferences." Anyone filling in the rulebook for a language migration should treat the path and naming rules as part of how the run picks up again, not as cosmetic choices.